Three approaches to one buyer, each with its own opening line, pain point and reason for reaching out, can be compared before settling on how a campaign speaks to that person. The Enginy plugin for Claude provides this comparison, according to its marketplace listing, through the skill called campaign-angle-finder.